**Two systems, two objects: where a Claude encryption key lives**

An organization that uses customer-managed encryption keys (CMEK) with Claude works with two separate objects. The key stays in the organization's own key management service (KMS). Claude stores a record that points to that key, and Anthropic keeps no copy of the key itself. Several CMEK rules follow from this split.

Rotation belongs to the KMS side. Generating new key material within the same key happens in the KMS, on whatever schedule the organization picks, and nobody has to touch Claude. Nothing needs undoing afterward, but earlier versions of the key should stay enabled.

Destruction also happens in the KMS, and Anthropic has no remedy for it. If the owner deletes the key, schedules it for deletion, or destroys its key material, Anthropic can't recover the data that the key protects and can't reverse the action. A key can arrive at this Deleted state from In use, where Claude reads and writes data, or from Unavailable, where requests fail.

The record belongs to the Claude side. **Delete encryption key** in the Claude Console removes the record, which is a different action from deleting the key in the KMS. The Console allows it only while no workspace uses the key, and an archived workspace counts as a user. A deleted record can't be restored.

Attachment is what puts the key to work. Once a key is attached to a workspace, it protects data written after it takes effect. On Claude Platform, the same step locks the workspace's data retention setting, and the attachment can't be reversed.